**Handoff memo: remaining EFS tasks for our staff organization**

You're taking over the last stage of our Enterprise Frontier Safeguards (EFS) rollout on Claude Platform. EFS is a beta offering. We serve Claude to our customers from one organization, and yesterday I created our internal organization in the Verification Portal. That second organization holds only our own staff's use of Claude, and its link to the customer-traffic organization is permanent.

Here is what's left, in order.

1. **Find out whether a copy is pending.** If the portal said it copies zero data retention (ZDR) to the new organization, wait until Legacy ZDR is on there. Requests sent earlier are retained, and setting up EFS early stops the copy. In the Claude Console, switch to the internal organization, reload **Data retention**, and look under **Policy for new workspaces** for **Legacy ZDR** in place of **Anthropic managed**.
2. **Set up EFS** in a new workspace inside the internal organization.
3. **Arrange payment.** An internal organization created in the portal needs its own credits or a contract before it can send requests.
4. **Verify.** Open the EFS setup guide and work through the steps under "Check your setup." Those steps are how EFS in an internal organization is confirmed, so please don't close the ticket until they're done.

If you hit a problem on the way, go to the EFS troubleshooting guide for platforms. It covers three kinds of trouble: a change that is refused, a control that is missing, and an error code. Write down the exact code before you look it up.

Leave HIPAA readiness off for the internal organization throughout. It can't be turned off once enabled, and the organization then can't get EFS.